To choose which help article to show after a declined question, a home-brewing assistant ran a regular expression over the sentence that the Claude API returned about the decline. It also crashed on unfamiliar reasons and resent requests whenever the reason was blank.

A refusal (a 200 response with `stop_reason: "refusal"`) includes a `stop_details` object with two fields for two audiences. `explanation` is text to display, and it shouldn't be parsed. `category` is the value for code to branch on, and that code should accept values it doesn't recognize.

```python
details = message["stop_details"]
article = HELP_ARTICLES.get(details["category"], GENERAL_ARTICLE)
```

When the refusal maps to no named category, `category` and `explanation` are both `null`. That `null` is the final value and not a placeholder, so the app should fall through to its general article instead of waiting for a reason.